How does a script know the deletion went through? A developer at a solar-panel installer, clearing Claude's data from the Slack channels of completed jobs, currently prints "done" whenever nothing crashes and would like to log real confirmation.

The Remove Slack Channel endpoint of the Claude Tag API (beta, Claude Enterprise organizations only) answers a successful request with a small object:

```json
{
  "type": "slack_channel_deleted",
  "slack_channel_id": "slch_011CZkZmRt4vNq8sHbYw2KdX",
  "id": "slch_011CZkZmRt4vNq8sHbYw2KdX"
}
```

The `type` value `slack_channel_deleted` confirms the removal. Both `slack_channel_id` and `id` hold the removed channel's `slch_` ID, so the script can compare either field with the ID that it sent and write it to the job log. The removal that this object confirms can't be undone.